The close-management skill in Anthropic's finance plugin lists five metrics to track across month-end closes. Close duration is the number of business days from period end to hard close, when the financial statements are finalized, and should fall over time. Adjusting entries after soft close (the point when journal entries are finalized) are those posted during management review and should be minimized. Late tasks, completed after their deadline, have a target of zero. Reconciliation exceptions, the reconciling items that require investigation, should decline over time. Restatements or corrections are errors found after close, and their target is zero.